The ai-governance-legal cold-start interview, from Anthropic's claude-for-legal repository, can be paused by saying "pause," "stop" or "let me come back to this." The skill then has Claude write a partial configuration to `~/.claude/plugins/config/claude-for-legal/ai-governance-legal/CLAUDE.md`, with `[PENDING]` markers (distinct from `[PLACEHOLDER]`) on unanswered fields and this comment at the top:

```
<!-- SETUP PAUSED AT: [section name] — run /ai-governance-legal:cold-start-interview to resume -->
```

Running the command again brings an offer to resume or start over, and questions already answered are not re-asked.